**Briefing: limiting the built-in tools in Claude Managed Agents**

Adding `{"type": "agent_toolset_20260401"}` to an agent's `tools` array in Claude Managed Agents grants all 8 built-in tools under the `always_allow` policy: `bash`, `read`, `write`, `edit`, `glob`, `grep`, `web_fetch` and `web_search`. The launch-your-agent skill's API reference shows three ways to narrow that.

**Require approval.** A permission policy is set for the whole toolset in `default_config` or for one tool in `configs`. This entry leaves everything allowed except `bash`:

```json
{"type": "agent_toolset_20260401",
 "default_config": {"permission_policy": {"type": "always_allow"}},
 "configs": [{"name": "bash", "permission_policy": {"type": "always_ask"}}]}
```

Three policy types exist: `always_allow`, `always_ask` and `auto`. With `auto`, the server judges each call and has three outcomes open to it, namely running the call, denying it, or pausing for approval. The reference warns that this is "not a human checkpoint" and says to keep `always_ask` on anything a person must review.

**Disable a tool.** Setting `enabled` to false turns a single tool off, as in `configs:[{"name":"web_fetch","enabled":false}]`.

**Restrict web reach.** The `web_search` and `web_fetch` tools each take a domain list in their `configs` entry. An entry uses `allowed_domains` or `blocked_domains`, one or the other. Values are plain hostnames, and a hostname covers its subdomains as well.

```json
{"type": "agent_toolset_20260401",
 "configs": [{"type": "web_search", "name": "web_search", "allowed_domains": ["example.com"]},
             {"type": "web_fetch", "name": "web_fetch", "allowed_domains": ["example.com"]}]}
```